**Fable and Mythos: covered by Agent Skills or not?** *Every sample I've seen uses `claude-opus-5-6`, and my project is on `claude-mythos-preview`.*

Covered, including your model. Seven Fable and Mythos IDs are supported for Agent Skills through the Claude API:

- **Fable:** `claude-fable-5-2`, `claude-fable-5-1`, `claude-fable-5`
- **Mythos:** `claude-mythos-5-2`, `claude-mythos-5-1`, `claude-mythos-5`, `claude-mythos-preview`

A sample written for `claude-opus-5-6` shows one supported choice among many. Set `model` to `claude-mythos-preview`, list your Skills (folders of instructions, scripts, and resources) under `container.skills` in the Messages API request, and include the code execution tool in the `tools` array, which Skills require on every model.